# Decision Guide: Which Way Should You Clean Up Claude Conversations?

Two questions determine the right procedure for tidying your Claude conversations: what kind of product you use, and what you want to change.

## Question 1: Is the product consumer or commercial?

Anthropic's Privacy Center gives its instructions for deleting and renaming conversations for consumer products. That group includes Claude Free, Claude Pro and Claude Max, as well as Claude Code when it is used by an account on one of those plans. Commercial products, such as Claude for Work and the Anthropic API, have their own separate documentation. Someone on Claude for Work should therefore consult the commercial material instead of relying on the steps below.

## Question 2: What do you want to change?

On a consumer product, three actions are available.

| Your goal | Action to use |
|---|---|
| Give one conversation a different name | Rename the individual conversation |
| Remove one conversation | Delete the individual conversation |
| Remove several conversations | Delete them in bulk |

**One conversation to remove.** Go to that conversation, click its name at the top of the screen, and select "Delete" when the options appear. Choosing "Rename" from those same options changes the name instead.

**Several conversations to remove.** Go to your Recents list, hover over each conversation you want gone, and check the selection box that appears. When every unwanted conversation is checked, click the "Delete Selected" button.

The individual route fits when you are already looking at the one conversation in question. The bulk route fits when the job covers more than one, since a single click on "Delete Selected" handles all the checked conversations.